A change in behavior, schema or model support is what leads Anthropic to publish a new version of one of its Claude API tools, and the earlier version stays available for integrations that already rely on it. For most tools, the date at the end of the `type` string, in `_YYYYMMDD` form, tells the versions apart. Not every model supports every tool or version; to find out programmatically whether a model accepts code execution or web search, use the Models API.